**Q: I have two plugins full of Claude Code extras. One, with themes and output styles, installs fine for claude.ai chat. The other, with a `bin/` folder, is rejected outright. What's the difference?**

The `bin/` folder is the cause. Executables in a top-level `bin/` directory load in Claude Code, but they can't be installed in chat or in Cowork, and those two surfaces respond by refusing the whole plugin, including the parts they would otherwise load.

Themes and output styles are handled more gently. Along with LSP servers and `settings`, they load only in Claude Code, and chat and Cowork just ignore them. An ignored component is skipped, so it doesn't block the plugin from being installed on that surface.